**Q: My hook script just calls `jq` and `python3` by name. Fine to leave as is when I move the plugin hook into managed settings on our SSH host for Claude Desktop?**

Change it. First install the programs that the scripts call, such as `python3` or `jq`, on the remote machine. Then name each program by its full path, and pick a path outside users' folders.

Full paths are needed in three places: in the body of the scripts, in the scripts' first lines, and in the hook's command in Claude Code's managed settings. If the hook later fails its test in a Claude Desktop SSH session, the programs are one of the things to recheck, along with the replaced plugin variables and the folder's permissions.